**New here. I have an API key in `ANTHROPIC_API_KEY` and just want one command that shows my Managed Agents deployments. What do I paste?**

This curl command lists them through the Claude API:

```bash
curl https://api.anthropic.com/v1/deployments \
    -H 'anthropic-version: 2026-10-21' \
    -H 'anthropic-beta: managed-agents-2026-04-01' \
    -H "Authorization: Bearer $ANTHROPIC_API_KEY"
```

The URL is the List Deployments endpoint on `api.anthropic.com`. The first header gives the API version, `2026-10-21`. The second names the Managed Agents beta, `managed-agents-2026-04-01`. The third sends your key as a bearer token, and it uses double quotes so that your shell substitutes the variable's value. A successful call answers with status 200 and a JSON page of deployments.